For six weeks, "fix the date format in the export docs" has sat on Henrik's list. Next to it are a config key that still has its old name and a dependency one version behind. None is hard, and none ever becomes urgent.

Small, well-understood changes like these suit Claude Tag. Henrik describes one in a Slack channel that has the GitHub repository granted, and it returns as a draft pull request linked to the thread:

```text
@Claude in acme/data-pipeline, the CSV export docs still describe the old date format. Update them to match the code and open a draft PR. Done means CI is green and the PR links back here.
```

The final sentence is a definition of done, a statement of what finished looks like. Including it lets the session check its own work. The draft arrives in the review queue under Claude's own GitHub identity.